**`notifications/message` is request-scoped in MCP**

`notifications/message`, the notification that carries log messages in the Model Context Protocol (MCP), is request-scoped in protocol version `2026-07-28`. It belongs to the request that set the log level through `io.modelcontextprotocol/logLevel` in `_meta`. The server MUST NOT deliver it on a `subscriptions/listen` stream, and MUST NOT deliver it on any stream except the one carrying the response to that request. The Logging feature is deprecated as of this same version.